To turn off a feature or set a timeout or size limit for Claude Desktop Code sessions, an admin puts variables like `CLAUDE_CODE_DISABLE_BACKGROUND_TASKS` or `BASH_MAX_TIMEOUT_MS` in the `env` of the Enterprise Admin Console's Claude Code JSON. This needs Claude Desktop 20.24353.0 or later, and it works only outside SSH and WSL. Sessions over SSH or in WSL take a narrower set: the **Desktop 3P** fields, plus certain other `env` variables from version 20.24353.0 on.